After a shared support session closes on a gym chain's membership site, the page keeps showing its "connected" label, and the developer on call, Lena, needs a signal for when to reset it. The Zoom Cobrowse SDK provides the `sessionEnded` event, which fires when the session is terminated. The API reference in the Zoom plugin from Anthropic's knowledge-work-plugins repository shows it like this:

```javascript
cobrowse.on('sessionEnded', () => {
  // Session terminated
});
```

The callback takes no arguments, which sets it apart from `sessionStarted`, whose callback receives a session object with `session.pin` and `session.sessionId`. Lena puts her label reset inside this callback, and if she needs the session ID at that point she keeps the one she received when the session started.